**Worked example: following policy through an SSH session in Claude Desktop**

Priya uses Claude Desktop v3.1623.0 to run Claude Code on the remote machine `gpu-01.example.com` over SSH. Her laptop has this managed settings file, and it is in force there:

```json
{
  "sshHostAllowlist": ["build-01.example.com"],
  "disableAutoMode": "disable"
}
```

The server-managed settings, pushed from the admin console, list both `build-01.example.com` and `gpu-01.example.com` in `sshHostAllowlist`.

**Can she connect?** Not yet. From v3.1623.0, Desktop reads `sshHostAllowlist`, `disableDesktopLocalSessions`, and `disableSshSavedPasswords` from both server-managed settings and the computer's Claude Code MDM policy or managed settings file. A host has to match each list, and the laptop's list lacks `gpu-01.example.com`. On an older version, the server-managed values alone would apply by default once fetched, which is why each key must be set there too.

**The fix.** The administrator adds the host to the laptop's list so that the two are the same. Matching lists matter because both aren't always enforced: not before Desktop has fetched server-managed settings after a launch, not after a sign-in to another organization or a personal account, and not with `managedSourcesBehavior` set to `"merge"`.

**Would an allowlist on the server's disk help?** No. Desktop reads `sshHostAllowlist`, `sshConfigs`, `disableSshSavedPasswords`, and `disableDesktopLocalSessions` on the local machine. The session itself reads the remote host's managed settings file, unless a higher-ranked source takes priority.

**Can she pick Auto mode?** The mode selector doesn't offer it, whatever the remote host sets, because `disableAutoMode` is in the managed settings in force on her laptop. `permissions.disableBypassPermissionsMode` removes Bypass permissions mode the same way. Placing either key in managed settings is what stops users from overriding it.